Setting an output cap of 250,000 tokens on a Message Batches API request goes beyond the usual maximum of 128,000. Values up to 300,000 become possible for `max_tokens` (`MaxTokens` in C# and Go, `maxTokens` in Java and PHP) once extended output, a beta feature, is switched on. Check the model first, because Claude Sonnet 5.6 and Claude Opus 5.6 still fail above 128,000 and the failure may only show up at the end of the batch. The switch is the beta header `output-300k-2026-03-24`.